The setup notes for a school-bus routing dashboard say to put the Microsoft Foundry resource name in an environment variable. A developer follows them, setting `ANTHROPIC_FOUNDRY_RESOURCE` and nothing else, and finds that the Anthropic CLI (`ant`) still isn't using Foundry.

That variable alone doesn't select the platform. The CLI picks Microsoft Foundry when one of three things is present: `ANTHROPIC_FOUNDRY_API_KEY`, `ANTHROPIC_FOUNDRY_AUTH_TOKEN`, or the `--foundry-resource` flag. This requires `ant` 2.6.0 or later, so an older install has to be upgraded first.

Credentials resolve on a first-match basis, which gives her one more thing to check. `ANTHROPIC_API_KEY`, `ANTHROPIC_AUTH_TOKEN`, a named profile, Workload Identity Federation variables, and the settings for Claude Models on Google Cloud (Anthropic managed) or Claude Platform on AWS all rank above Foundry.